User IDs and a workspace ID appear inside nested objects in the example response for re-enabling a Claude API key. A `user_...` value sits under `id` in `created_by`, whose `type` is `"user"`, and under `user_id` in `principal`, whose `type` is `"user_actor"`. A `wrkspc_...` value sits under `workspace_id` in `scope`, whose `type` is `"workspace"`. At the top level, `key_type` reads `"user"` and the key's own `id` has the prefix `apikey_`. All of these belong to the `APIKey` object returned by Enable API Key, `POST /v1/organizations/api_keys/{api_key_id}/enable`.